**When the interface must display a mid-run report**

A chat interface may need to show Claude's report on one async job even though Claude goes on to call `wait` for another. Such a report is text before a tool call, which some Claude models can return as an empty `thinking` block. The Claude API pattern for this is a tool that sends the user a message. It belongs in `tools` from the first request onward, and the system prompt explains its use: reports go through it while calls run, and plain text replies resume once no call is running.